A bookkeeper named Priya helps a client who sells custom furniture. The client asks which figures a growth report from Claude will show, and how much detail comes with each.

In Anthropic's Small Business plugin, the growth-pulse skill's output template answers with five lines under the heading "The numbers":

```
**Revenue** — <value>, <delta> · <channel breakdown in one line>
**Leads** — <count>, <delta> · <top source>
**Win rate** — <percent>, <delta>
**Ad return** — <multiple> on <spend> · <cost per lead, with trend>
**Sentiment** — <score>, <delta> · <dispute or churn signal>
```

A delta is the change in a figure, such as up 4% vs. June. Revenue, leads, win rate and sentiment each show one. Ad return instead pairs its multiple and spend with cost per lead and its trend. The template's made-up example fills that line as "2.1x on USD 3,200 · cost per lead USD 18, down from USD 31".